A solo developer has finished writing a Terraform configuration for his Anthropic organization and wants to try it from his own laptop. He is sitting at his shell prompt and needs to sign in with enough rights to apply it.

For terminal use, the Anthropic Terraform provider's README gives two commands. The first logs in with the `ant` CLI, and the second selects the profile:

```sh
ant auth login --profile admin --scope org:admin
export ANTHROPIC_PROFILE=admin
```

The login names the profile `admin` and requests the `org:admin` scope. The `ANTHROPIC_PROFILE` environment variable is then set to that same profile name. One check remains: with a profile, he should unset `ANTHROPIC_API_KEY` and `ANTHROPIC_AUTH_TOKEN`, since the provider uses them first. After that he can run `terraform init` and `terraform apply`.